**Q: I'm new to running experiments in PostHog. What experiment tools come with the connector for Claude?**

Four experiment tools appear on the PostHog connector's Claude marketplace listing:

- `experiment-create`
- `experiment-get`
- `experiment-get-all`
- `experiment-results-get`

The listing's description says the connector lets you run and monitor experiments through natural conversation. All four names begin with the singular `experiment-`, including `experiment-get-all`. That differs from the connector's insight and dashboard tools, where the matching names are plural: `insights-get-all` and `dashboards-get-all`. The tool with "results" in its name is `experiment-results-get`, which is the last entry in the connector's Tools list.